**I'm deciding whether to add Circle Skills to Claude and would like to know what's in it first. Which skills does it list?**

The Circle Skills plugin's page in the Claude marketplace lists these skills, among what it includes:

- accept-agent-payments
- agent-wallet-policy
- bridge-stablecoin
- fund-agent-wallet
- pay-via-agent-wallet
- recover-eco-funds

Three of them concern a Circle agent wallet: agent-wallet-policy views its spending caps, fund-agent-wallet adds USDC to it, and pay-via-agent-wallet handles paid services with automatic USDC payment. Of the others, accept-agent-payments is for monetizing an API or similar resource, bridge-stablecoin builds USDC bridging, and recover-eco-funds recovers USDC from legacy Eco deposits.